**A 15-minute breakout session with a 60-second warning (Zoom Windows Meeting SDK)**

Fifteen-minute breakout rooms that close by themselves, with a one-minute warning first, are what the Zoom plugin's breakout rooms example (anthropics/knowledge-work-plugins) configures in the Zoom Windows Meeting SDK. The value 15 goes in `timerDuration`, which counts minutes. Switching the timer on is done with `IsBOTimerEnabled`, and automatic closing at its end with `IsTimerAutoStopBOEnabled`. For the warning, `countdown` is set to `BOStopCountdown_Seconds_60`. All four are fields of the `BOOption` struct.

```cpp
BOOption option;
option.IsBOTimerEnabled = true;
option.timerDuration = 15;
option.IsTimerAutoStopBOEnabled = true;
option.countdown = BOStopCountdown_Seconds_60;
```